**Custom tool search: should my reply copy the `tool_search_tool_result` block that the built-in search emits?**

No. That block is the server-side format used internally by Anthropic's built-in tool search tool. When Claude calls a search tool that you implemented on the client side, answer the Claude API with an ordinary `tool_result`, and place `tool_reference` blocks in its `content` array:

```json
{
  "type": "tool_result",
  "tool_use_id": "toolu_your_tool_id",
  "content": [{ "type": "tool_reference", "tool_name": "discovered_tool_name" }]
}
```

Here `tool_use_id` is the ID of Claude's call to your search tool, and `tool_name` names a tool that your search found. The API expands each reference into the full tool definition before showing it to Claude. Always use this shape for custom implementations.